A museum's exhibitions team has its own routine for arranging object loans, and nothing ready-made in Claude Cowork resembles it. The registrar has browsed what is available and come up empty.

When a workflow doesn't fit any existing plugin, the team can build its own. A plugin is a packaged set of skills built around a job, each skill being one playbook. The registrar builds it by working with Cowork, which bundles the skills the workflow needs, includes any connectors the workflow depends on, and packages the result for easy installation into her instance of Cowork.

One check comes first: her admin may have already published plugins for the organization, and these appear in the Directory at Customize → Plugins.